**Fine-grained tool streaming and the context-1m beta in Python**

Fine-grained streaming for tools became supported in Anthropic's Python SDK on 2025-06-10. The release was 0.54.0, and the identifier it supported was `fine-grained-tool-streaming-2025-05-14`. Two months later, on 2025-08-12, the library's list of betas grew by one entry with release 0.63.0. That beta value was `context-1m-2025-08-07`. A project below 0.54.0 came before both of these additions.